**Q: I uploaded my creator's selfie and prompted "Compose a vertical 9:16 UGC selfie frame using two references...". It's clearly her face, but the picture looks synthetic now. What happened?**

The QuickDesign skill's avatar reference (quickdesign plugin, anthropics/claude-plugins-community) calls that a compose-style prompt and describes this outcome. According to the reference, such wording makes `nano-banana-2` / Gemini Flash Image render a fresh image inspired by your references instead of changing the selfie itself. The person's identity is preserved, which is why you still recognize her. What gets lost is the original photo's lighting, grain and lo-fi authenticity, so the result feels polished and synthetic. For UGC (user-generated content) ads where the setting stays the same, the skill recommends prompts that begin with an edit instruction.